**A session total that goes down**

Elena runs a translation agency's chat tool and shows a figure labeled "used this session" in its footer. Translators point out that the number sometimes drops after a new turn, which a cumulative figure should never do.

Her footer reads `apiUsage` from the `ContextUsageResponse` that `ClaudeSDKClient.get_context_usage()` returns in the Python Agent SDK. That key holds the usage from the latest API response only. It isn't a running total for the session, so the label is wrong. The key is also optional, and its value can be `None`.

```python
def latest_usage(usage):
    latest = usage.get("apiUsage")
    return latest if latest is not None else {}
```

Elena relabels the figure "last response". To show how much of the context window is currently occupied, she reads `totalTokens`, the session's current context usage.